A chat app can keep all of its state in Claude Managed Agents sessions. The list of threads in the sidebar comes from `sessions.list`, and a past conversation is rebuilt by running its event log through a single pure reducer. When a user attaches a file in the composer, it goes to the Files API and is mounted in the sandbox first, and the message follows. This design belongs to the `assistant-ui/` quickstart in claude-quickstarts, a browser spreadsheet analyst made wholly of assistant-ui primitives that works without credentials for any third party.